An instructional coach notices that a fourth-grade team's "understanding" quizzes contain only numbers and symbols, and she suspects they reward memorized steps.

The math reference of Anthropic's `k12-check-for-understanding` skill addresses this directly. For a conceptual check in grades K–8, it tells Claude that at least one item must include or describe a diagram, number line, area model or tape diagram, because an all-symbolic conceptual item measures procedure instead.

A procedural check has its own requirement: at least one item shows work as a student would. That can be a partially worked problem, a worked example with an error to find, or a show-your-work prompt. One further rule guides the choice in either case. If the confirmed component of the standard names a representational form, that form is the one to use.